A systems administrator has finished deciding who may talk to her team's Discord bot and wants those rules to stay fixed while the bot runs, even if the settings file is edited.

The Claude Code Discord plugin in Anthropic's claude-plugins-official repository has a mode for this:

```
DISCORD_ACCESS_MODE=static
```

Normally the plugin's server re-reads `~/.claude/channels/discord/access.json` on every inbound message. In static mode the access config is pinned to whatever was on disk when the server booted.

The cost is that pairing cannot be used. Pairing is the default flow in which an unknown sender receives a 6-character code and the owner approves it with `/discord:access pair <code>`. That flow needs to write state at runtime, so it is unavailable in static mode. The administrator therefore needs her intended users in the file at boot.